**Troubleshooting the Claude reranker from the Cookbook RAG guide**

These entries apply to the Python function `rerank_results` in the Claude Cookbook's retrieval augmented generation (RAG) guide of July 2, 2024. It has `claude-haiku-5-5` reorder vector search results. The prompt asks for only the index numbers of the `k` most relevant documents, in order of relevance, comma-separated, inside `<relevant_indices>` XML tags.

**The reply has no closing tag.** That is intended. The request sets `stop_sequences=["</relevant_indices>"]`, which trims the closing tag and leaves text like `<relevant_indices>1, 4, 7`. The parser needs only the opening tag:

```python
indices_str = response_text.split("<relevant_indices>")[-1].strip()
for idx in indices_str.split(","):
    try:
        relevant_indices.append(int(idx.strip()))
    except ValueError:
        continue
```

**Documents come back in the original search order.** One of two fallbacks may have run. If the console shows "An error occurred during reranking:", an exception was caught and the function returned `results[:k]` without reranking. If that message is absent, check whether any index was parsed. An empty list is replaced with `list(range(min(k, len(results))))`, the top `k` in original order. The function prints both `indices_str` and `relevant_indices`, which shows what was parsed.

**Fewer than `k` documents are returned.** Some indices may have been discarded. Items that fail `int()` conversion are skipped, and numbers that are too large are removed by this line:

```python
relevant_indices = [idx for idx in relevant_indices if idx < len(results)]
```

**The model listed more than `k` indices.** No action is needed, because only `relevant_indices[:k]` is used to build the result.